**Flags or stdin body in `ant`: do I have to pick one per command?**

No, a single command can use both. The `ant` CLI merges the fields of a JSON or YAML stdin document with your flags, and when both set the same field, the flag takes precedence. This command creates an agent (a beta resource, hence the `beta:` prefix) from the two inputs together:

```bash
ant beta:agents create \
  --name "Researcher" --model '{id: claude-opus-5-6}' <<'YAML'
system: "@./prompts/researcher.txt"
YAML
```

The name and model come from flags. The system prompt comes from the heredoc, where the quoted `@` path tells the CLI to read `./prompts/researcher.txt` and send its contents as the `system` field.